**Shape of a `cost_report` response**

The `data` array is the core of a `cost_report` response from Anthropic's Usage & Cost Admin API. Its elements are time buckets, each covering one span of time. A bucket has a `starting_at` timestamp, whose first 10 characters are the date, and a `results` list. Entries in `results` include `amount`, `currency`, `workspace_id` and `description`. This Python loop walks a parsed JSON response:

```python
for bucket in response.get("data", []):
    date = bucket["starting_at"][:10]
    for result in bucket["results"]:
        print(
            date,
            result.get("amount", 0),
            result.get("currency", "USD"),
            result.get("workspace_id", ""),
            result.get("description", ""),
        )
```